A front-end developer at a small logistics company is building a screen where dispatchers edit rows of shipments in the browser, and the totals need to be worked out the way a spreadsheet would do it. She uses Claude while she codes and wonders whether there is an add-on that covers both halves of the job, the editable table and the calculations.

The Claude marketplace has a plugin for this pairing, called Handsontable Skills. It provides Claude skills for two libraries. One is Handsontable DataGrid, a JavaScript data grid component, which corresponds to her table of shipments. The other is HyperFormula, a headless spreadsheet calculation engine, which corresponds to her totals. She can find the listing at claude.com/marketplace/plugins/handsontable-skills, where an "Add to Claude" link opens in a new tab.